# Lab exercise: a preflight linter for Claude Haiku 5.5 requests

A 400 from the Claude API cannot be fixed by retrying, so catching bad fields before sending saves a round trip. This Python function inspects a request dictionary bound for Claude Haiku 5.5.

```python
def lint_haiku_5_5(req):
    problems = []
    thinking = req.get("thinking", {}).get("type")
    effort = req.get("output_config", {}).get("effort")
    if thinking == "enabled":
        problems.append("budget_tokens thinking")
    if thinking == "disabled" and effort in ("xhigh", "max"):
        problems.append("thinking off above high effort")
    problems += [p for p in ("temperature", "top_p", "top_k") if p in req]
    if "fallbacks" in req:
        problems.append("fallbacks list")
    if any(t.get("type") == "computer_20250124" for t in req.get("tools", [])):
        problems.append("send computer_toolset_20260801")
    return problems
```

**Why each rule exists.** Claude Haiku 5.5 rejects `thinking: {type: "enabled", budget_tokens: N}`. It accepts `{type: "disabled"}` at effort `high` or below and rejects it at `xhigh` or `max`. Claude Opus 5 follows that same effort rule, and because it thinks by default, omitting `thinking` there runs adaptive thinking.

The sampling rule matches API version `2026-10-21`, where any value of the three parameters fails. On an earlier version, Claude Haiku 5.5 rejects a non-default `temperature` or `top_p` and any `top_k`. A `fallbacks` list fails because the model has no server-side fallback. The `computer_20250124` rejection holds on the Claude API and Google Cloud.

**Extend it.** Add checks for two more Claude Haiku 5.5 errors: an assistant prefill (the start of the reply supplied in an assistant message) and a per-message effort change while thinking is off.

**Limit.** The linter does not fit Claude Haiku 4.5, which accepts `budget_tokens` and prefill on every API version, and the sampling parameters only on `2023-06-01`.